"Teach auto mode about your environment?" is the title of a Claude Code dialog that offers to run `/auto-mode-setup`, the command that drafts trusted-infrastructure entries for the auto mode classifier. It appears at the end of a turn once two conditions hold: auto mode has blocked several actions, and you still have no `autoMode.environment` entries. Selecting **Don't show again** in the dialog stops the offer while leaving the command available.